**Q: I thought a failing readiness check restarts the pod. Is that how the enterprise-devops Kubernetes skill explains it?**

No, restarting belongs to the other probe. In the Kubernetes Operations skill from the plugin-dev plugin's advanced plugin example (`anthropics/claude-plugins-official`), the `livenessProbe` restarts unhealthy pods, while the `readinessProbe` removes unready pods from the service. The skill calls health checks essential for reliability and gives this sample:

```yaml
livenessProbe:
  httpGet:
    path: /health
    port: 8080
  initialDelaySeconds: 30
  periodSeconds: 10

readinessProbe:
  httpGet:
    path: /ready
    port: 8080
  initialDelaySeconds: 5
  periodSeconds: 5
```

Both probes use port 8080. Liveness checks `/health` with a 30-second initial delay and a 10-second period, and readiness checks `/ready` with 5 seconds for each.